Claude Desktop versions before 6.6395.0 can produce exports that leave out the attached files or output files of a chat or task. On third-party (3P) deployments, a user notices this after importing on the new device, when a chat or task lacks those files. The files are obtained with a new export. Updating the old device before exporting avoids the 100 MB limit that those earlier versions apply.